**`GITHUB_TOKEN` and Claude Code's background marketplace check**

`GITHUB_TOKEN`, or another provider token set in the environment, does not by itself authenticate the check for new commits that Claude Code's background auto-update runs against a private plugin marketplace. A token takes effect through a git credential helper. One example is the `gh` CLI's helper, which reads both `GH_TOKEN` and `GITHUB_TOKEN`. A user who only exports the variable, with no helper that reads it, has not authenticated the check.